`Schema is too complex for compilation.` is a message that a Claude structured outputs request can return. For this message, or on hitting the complexity limits, try these in order:

1. Mark only critical tools as strict, relying on Claude's natural adherence for simpler tools.
2. Flatten nested structures, since deeply nested objects with optional fields compound the complexity.
3. Split strict tools across separate requests or subagents.

On Claude 5.5 and earlier models, also reduce optional parameters.